**Q: Is there an Anthropic example of moderating content against our own written policy, where the model doesn't make the final call?**

Yes. The Claude Cookbook guide "Content policy enforcement with Claude", published August 13, 2026, is a Python notebook (Python 3.10+, with an Anthropic API key) that builds this pipeline. Claude does two jobs: it compiles the policy prose into deterministic JSON rules, and it extracts typed fields from each piece of content, including creative images. A separate rule engine, which never calls a model, checks those fields against the rules and produces an auditable verdict. The guide runs the same pipeline over ad creatives, marketplace product listings and user comments. Its companies, brands and policies are made up, so its rules are not compliance guidance.